**Checking a Managed Agents event type in Go after upgrading to SDK v2**

To recognize an agent message among beta Managed Agents events, Claude Go SDK v2 code matches the string `"agent.message"` directly:

```go
switch event.Type {
case "agent.message":
}
```

Earlier code wrote `case string(anthropic.BetaManagedAgentsAgentMessageEventTypeAgentMessage):`, but that constant belonged to a single-member enum that v2, the first release on API version `2026-10-21`, removes. Your own declarations that named such an enum type need the replacement type that the field now has, for example `constant.AgentMessage`. When you need the value from that type, call `constant.ValueOf[constant.AgentMessage]()`.